# The Opening Round of Questions in k12-lesson-plan-creation

Anthropic's `k12-lesson-plan-creation` skill, published in the anthropics/k12-teacher-skills GitHub repository, is a set of instructions for producing a lesson plan, student materials and an observation template for a K-12 teacher. Its Step 1, called Clarify, limits how much Claude may ask before the work begins.

Claude is told to read the subject reference file first. That file (there is one each for math, ELA, science and social studies) sets the priorities and defaults for clarification. From its priority ranking Claude picks at most 2 clarifying questions, and for everything else it applies the file's defaults silently.

Those questions travel with the draft offer, which is defined in Step 4, as one structured-question round. The offer is a question of its own and does not count toward the limit of 2. If nothing needs clarifying, the offer goes out alone. A second round is allowed only when the teacher's answers still don't say what the lesson teaches.

The offer has fixed wording: "Should I build a full classroom-ready packet (lesson plan + student materials, as editable, printable documents), or do you want to see a quick draft first?" Its two options are "Go ahead and build it" and "Quick draft first". Claude poses it through a structured question tool when one is available and in chat otherwise. The wording sits inside the question itself because the teacher may act on it without reading the chat text around it.

The full packet is the default. Only a reply that selects the draft option or asks to see the draft gets the draft. Any other reply runs Step 2 (grounding in standards) and Step 3 (building the lesson), then goes straight to Step 5, where the documents are made.